# Retrospective: reusing a coding agent for a pricing report in Claude Managed Agents

Consider a team that runs a coding agent on Claude Managed Agents through the TypeScript SDK and then points it at a competitor-pricing report. This retrospective traces why that agent could not read any prices.

**The job.** The team chose an outcome, started by the `user.define_outcome` event: the harness grades each iteration against a developer-written rubric, and the agent revises until the work passes. They kept the starter report rubric, which asks for a single `report.md` in `/mnt/session/outputs/`, a source URL for every claim, a summary table with one row per competitor, prices current as of the run date with each row saying where it was read from, and no placeholder text, TODOs or empty sections. Those criteria are a starting point to tune, but the team wanted the sourcing lines as written.

**First cause.** The agent's built-in toolset entry was unchanged from its coding days:

```typescript
{
  type: "agent_toolset_20260401",
  default_config: { enabled: true, permission_policy: { type: "auto" } },
  configs: [
    { name: "web_fetch", enabled: false },
    { name: "web_search", enabled: false },
  ],
}
```

`default_config` sets the defaults for the built-in tools, while `configs` switches off the two web tools by name. A job that reads live prices needs both at `enabled: true`.

**Second cause.** The environment used `limited` networking with nothing in `allowed_hosts`. In that mode the web tools reach listed hosts only, so even after being enabled they return no page or search result until hosts are added.

**Resolution.** The team enabled both tools and listed the competitors' sites in `allowed_hosts`. They also noted the side effect: every listed host is reachable from the sandbox, not just from the web tools.